This Python call works on Claude Sonnet 4.6, but its thinking budget returns a 400 error on Claude Sonnet 5.6:

```python
client.messages.create(
    model="claude-sonnet-4-6",
    max_tokens=16000,
    thinking={"type": "enabled", "budget_tokens": 10000},
    messages=[{"role": "user", "content": "..."}],
)
```

The migrated version swaps the model ID, drops the budget in favor of adaptive thinking and gains one new argument:

```python
client.messages.create(
    model="claude-sonnet-5-6",
    max_tokens=16000,
    thinking={"type": "adaptive"},
    output_config={"effort": "medium"},
    messages=[{"role": "user", "content": "..."}],
)
```

Control over how much the model thinks now sits outside `thinking`, in the `effort` key of `output_config`.